**Scenario: Claude Desktop launches while its bootstrap server returns `5xx`**

A laptop gets its Claude Desktop settings from a bootstrap server, the organization's HTTPS configuration endpoint. The last response it applied included these keys:

```json
{
  "disableAutoUpdates": true,
  "desktopHome": "off"
}
```

The user stays signed in, quits the app, and relaunches during a server outage. The device has a small record saved from that last response, and the record determines what carries over.

Updates remain blocked. On Claude Desktop 7.37095.0 or later, `disableAutoUpdates` set to `true` persists from launch to launch without expiring. The `5xx` doesn't clear it, and neither would a `401` or a response to a request made with nobody signed in. The block ends after a launch brings a usable response that omits the key or sets it to `false`, either at that launch or the next. A sign-out also ends it.

Claude's virtual machine stays unused. In Claude Desktop 19.28495.1 or later, a response that leaves the virtual machine unused, which `desktopHome` set to `off` does, is saved as a mark. The app neither downloads nor starts the virtual machine until it applies a response from the server.

Credentials and MCP servers from the earlier response aren't in the record, nor are other lists such as the folders the app may use. The availability of the Claude and Code tabs isn't recorded. On the inference side, the record can say only that the server named a connection different from the device's own, or that it named the Claude API as the provider.